Between rounds of a chess tournament, a commentary tool asks Claude for a summary roughly every half hour, always under the same long briefing on players and openings. Its Go developer added a timer that fires a throwaway request every few minutes, hoping to keep the briefing warm.

A longer prompt cache lifetime matches this schedule directly. On the Claude API, the marker made by `anthropic.NewCacheControlEphemeralParam()` has the default TTL (time to live) of 5 minutes, which is shorter than the gap between rounds. The Claude Go SDK offers a 1-hour TTL through a struct literal:

```go
System: []anthropic.TextBlockParam{{
    Text:         briefing,
    CacheControl: anthropic.CacheControlEphemeralParam{TTL: anthropic.CacheControlEphemeralTTLTTL1h},
}},
```

The constant really does contain `TTL` twice: `CacheControlEphemeralTTLTTL1h`. After removing the timer, the developer can check for cache hits in `resp.Usage.CacheReadInputTokens` and `resp.Usage.CacheCreationInputTokens`.